Two colleagues working on a houseplant-diagnosis app compare notes after an eval run of their Claude API prompt. One saw each leaf photo next to Claude's advice. The other saw only links and suspects that the runner lost the pictures.

Nothing was necessarily lost, because the `/claude-api hillclimb` workflow has two report types that treat artifacts differently. The full viewer renders them in its Transcripts tab through prebuilt slots, and the runner only has to fill those slots with `attachments` entries:

```json
"attachments": [{"kind":"image","ref":"baseline/inputs/leaf_5.png","alt":"leaf photo"}]
```

The lite report renders no artifacts at all and just links each trace file, the saved conversation for a case. Someone using it opens the photo from the path in `ref`. That path should be relative to the flow root (the directory containing `baseline/`) whichever report gets built.